# A pairing session: answering a two-part question with Claude search results

*Two developers are planning a product assistant on the Claude Messages API with `claude-opus-5-6`.*

**Ines:** A visitor asks, "What does Acme Dashboard do, and what plans is it available on?" We already have the overview page on hand, but pricing lives in the knowledge base. Do we have to pick one delivery route?

**Tomek:** No. Send the overview as a `search_result` block, the content type that carries citable text, right beside the question. It covers what the product does. Our custom `search_knowledge_base` tool then fetches the plans, and with citations enabled on both results the answer cites each source.

**Ines:** In the same reply?

**Tomek:** Yes. The Messages API lets user-message results and tool-returned results share a conversation. Managed Agents would not, since it accepts them only in tool results.

**Ines:** Where does the pricing result go?

**Tomek:** Into a message with `"role": "user"`. That message has a `tool_result` block, its `tool_use_id` matches the `id` of the assistant's `tool_use` block, and the search result sits in its `content` array.

**Ines:** I'd add a text block there saying how many hits we found.

**Tomek:** That returns a validation error. Once a `tool_result` contains a `search_result`, every block in it must be one. Put the note inside a result's own `content` array as a text block.

**Ines:** And how do I tell the two citations apart?

**Tomek:** By order. `https://docs.company.com/overview` comes first, so its citation has `search_result_index: 0`. `https://docs.company.com/pricing` arrives later in the tool result and gets `search_result_index: 1`. Each result has only one text block, which makes both citations show `start_block_index: 0` and `end_block_index: 1`.